**Q: Our Claude for Government tenant has many organizations. Can one Compliance API key pull events for all of them?**

Yes, a tenant-level key does that. Claude for Government release 2026.09.11.1 added tenant-level Compliance API keys. A tenant-level key returns the events of every organization in the tenant together with tenant-level activity. As released, tenant administrators could create, list, and revoke these keys on the tenant portal's **Compliance API keys** page under Settings.

You may see a different page name. Release 2026.12.16.1 renamed the page to **Admin API keys** where tenant usage keys (in beta) are available, and there you choose what each new key can read. Also, release 2026.10.14.1 changed the Compliance API to return only the most recent 30 days of activity.